# Questions and Answers on the ShipBob Connector for Claude

**Which merchants get the connector?**
All of them. The ShipBob connector, which links Claude to a merchant's ShipBob account, is included for every ShipBob merchant.

**Who is responsible for it?**
ShipBob is both the builder and the maintainer of the connector.

**What does ShipBob say it changes about daily work?**
According to ShipBob's listing in the Claude marketplace, a merchant can manage fulfillment operations and get answers about them in seconds, with no dashboard to open. The listing adds that asking a question returns data the merchant would otherwise build a report for, and that orders and inventory can be managed without switching tools.

**Which tools deal with products?**
Tools are the named operations that the connector offers Claude, and seven of them carry the `products-` prefix:

- `products-get-product`
- `products-get-product-by-productid`
- `products-get-variants-by-productid`
- `products-get-taxonomy`
- `products-get-taxonomy-by-id`
- `products-get-packaging-requirement`
- `products-get-parent-by-id`

**Is there anything beyond inventory, orders and products?**
Three more tools are on the list. The channels area has `channels-get-channel`, the billing area has `billing-get-invoices`, and there is an analytics tool called `ask-analytics`.

**How many tools does the connector list in total?**
It lists 24: eight for inventory, six for orders, seven for products, and the three for channels, analytics and billing.